Over a year, Chen's platform team has collected dozens of procedures for its coding agent in one long document, which gets pasted in full at the start of every session. Most sessions need only one of the procedures.

Agent Skills suit this, because they let an agent access many skills without loading all their instructions up front. The approach is called progressive disclosure. Chen splits the document into skills, each a folder with a `SKILL.md` file that has a `name`, a `description` and a body of instructions. The agent then works in three stages:

1. **Discovery:** when the chat session starts, it scans the default skill directories and reads only each `name` and `description`.
2. **Activation:** it matches a request to a description and loads that skill's full body into context.
3. **Execution:** it follows the body's instructions.

In VS Code with GitHub Copilot, the folders go in `.agents/skills/`.